`claude-mythos-5-2` identifies Claude Mythos 5.2, which Anthropic launched on November 9, 2026 for demanding reasoning and long-horizon agentic work. Access was limited to organizations verified through Anthropic's verification programs, the Cyber Verification Program being one example. Input cost $8 USD per MTok (million tokens) and output cost $40 USD per MTok. The model required 30-day data retention, and zero data retention was unavailable without Anthropic's express authorization.